Nobody at the knitting-pattern startup remembers switching on internet access, yet its yarn-substitution agent has begun citing web pages. The settings history shows one recent edit: a colleague added a cap on how much of each page the model reads.

That edit is the cause. A self-hosted Claude Managed Agents server turns on its web tools, `web_search` and `web_fetch`, in two ways. One is the explicit switch in the YAML settings file:

```yaml
web_tools:
  enabled: true
```

The other is adding any of the three limit settings: `web_tools.allowed_domains`, `web_tools.blocked_domains` or `web_tools.max_content_tokens`. The colleague added the last of these and applied the change, which either route requires. Whichever route is used, search queries and fetched URLs can carry session text to the inference provider's search service and to the sites that the agent reads.